Getting events as they are generated, with a second model on standby in case of a refusal, takes one call in the Claude API's Python SDK. Streaming is switched on by `stream=True`. Server-side fallback, the beta that performs the retry inside the same call, is requested with `fallbacks="default"` and its header in `betas`.

```python
client = anthropic.Anthropic()

stream = client.beta.messages.create(
    model="claude-fable-5-2",
    max_tokens=1024,
    messages=[{"role": "user", "content": "Explain how stack canaries work."}],
    fallbacks="default",
    betas=["server-side-fallback-2026-07-01"],
    stream=True,
)
```

The usual `model`, `max_tokens` and `messages` go in too, and the method is the beta one: `client.beta.messages.create`.